Who sends the bill for reviewing sessions on a self-hosted Claude Managed Agents server? Follow the path of a review to find out. Risk detection, the feature that performs the reviews, calls Claude Haiku 5.5 whenever it does one, and the call travels through a service that your server uses for model access. The charge comes to you from that same service, which is called the server's inference provider.